Priya, a clinical professor running a housing clinic, supervises eight students who each keep their own notes on hearings and filings. On Monday morning she wants one place that tells her what falls due this week across every case.

The `deadlines` skill in the legal-clinic plugin of Anthropic's claude-for-legal GitHub repository is built for this. Invoked as `/deadlines` or `/legal-clinic:deadlines`, it tracks case deadlines for law school clinics and acts as the clinic's central operational record. It is meant for four kinds of request from a student or supervisor: adding a deadline, asking what's due this week, getting a deadline report, and updating a case deadline. Priya runs `/deadlines` with no flag and gets the default report, which rolls deadlines up across all cases. Her students log new dates in the same record with `/deadlines --add`.